# Lab session: from an empty file to a validated tool call

**Goal.** Use the Anthropic Python SDK and `claude-opus-5-6` to obtain tool arguments that conform to a schema. The feature is strict tool use, and it takes three steps.

**Step 1: describe the input.** Write a JSON schema for the tool's `input_schema`.

**Step 2: switch on strict mode.** Add `"strict": True` to the tool's dictionary, then send the request.

```python
weather_tool = {
    "name": "get_weather",
    "description": "Get the current weather in a given location",
    "strict": True,
    "input_schema": {
        "type": "object",
        "properties": {
            "location": {
                "type": "string",
                "description": "The city and state, e.g. San Francisco, CA",
            },
        },
        "required": ["location"],
        "additionalProperties": False,
    },
}

client = anthropic.Anthropic()
response = client.messages.create(
    model="claude-opus-5-6",
    max_tokens=1024,
    messages=[{"role": "user", "content": "What's the weather like in San Francisco?"}],
    tools=[weather_tool],
)
print(response.content)
```

**Step 3: handle the call.** Confirm that the stop reason is `tool_use`, because schema conformance is guaranteed under that condition. Then find the content block with `"type": "tool_use"`. For this prompt it has `"name": "get_weather"` and `"input": {"location": "San Francisco, CA"}`. With `x` as the block's position, `response.content[x].input` holds the validated arguments to pass to your function.

**Discussion question.** A string location hides type problems, so consider a booking tool that needs `passengers: int`. What reaches the function when a user asks for two seats?

**Answer.** With the flag set and a `tool_use` stop, `claude-opus-5-6` supplies `passengers: 2`. Without the flag, the function might be handed `"two"` or `"2"` instead.